**Check text taken from the desktop before forwarding it**

Copied text or a window's title may look like harmless data to hand to another part of your system. It needs checking first, and it should not be run, because everything on the screen is untrusted. Pages and notifications may try to divert Claude's typing to the wrong window or provoke an action with real effects, and the display steers the model's next move (with `claude-opus-5-6` or another supported model). This precaution is the fifth safety step for drivers built on the beta computer toolset in Claude's Python and TypeScript SDKs.